**Q: Splitting on headings worked great on my markdown files, so I'm planning to use it for everything our users upload to our Claude on Vertex AI RAG app. Any reason not to?**

Yes, there is one major limitation. What you are using is structure-based chunking, which splits documents along their natural organization: headers in markdown files, or paragraphs and other structural elements in other formats. In a RAG (Retrieval Augmented Generation) pipeline it works very well when you have guarantees about document structure.

Many documents don't have consistent structure, though. Plain text files, PDFs and user-uploaded documents might have no clear structural markers to split on. For unknown document formats, character-based chunking is the safest bet.